An unattended Claude Code session can stall when a tool call reaches a permission prompt and nobody is there to approve it. From Claude Code 2.1.319, the session no longer has to stop and wait at that point: the call that would have waited for approval can be denied while Claude carries on with the turn. Sessions left running alone stop less often as a result. The setting that produces this behavior is `permissions.denyInsteadOfPrompting`, and it takes effect when its value is `true`.